The identity provider at an engineering consultancy lists every group membership inside each token. For the proposal-drafting service, which belongs to hundreds of project groups, the token has grown past 20 KiB, and it can't be traded for Claude API access.

In Workload Identity Federation (WIF), the JWT sent as the `assertion` field of `POST /v1/oauth/token` can be at most 16 KiB. The consultancy needs a smaller token from its provider, for example one without the group list.

The signature has its own constraint. Anthropic accepts only asymmetric algorithms from the RSA and ECDSA families: ES256, ES384, ES512, RS256, RS384, RS512, PS256, PS384 and PS512. It rejects HMAC (`HS256`, `HS384`, `HS512`) and `none`, so an unsigned test token won't work either.